Claude can be asked to analyze a broken navigation structure, and Anthropic's article "Build responsive web layouts" (October 10, 2025) lists approaches it can suggest. These are converting to a hamburger menu (a collapsed menu) at a breakpoint, adjusting padding and font sizes to prevent wrapping, and restructuring the navigation hierarchy to reduce the horizontal space required. The article adds that the solution depends on the cause: too many items, items that are too wide, or container constraints that don't flex properly.